Before benchmarking a tax-research assistant, an engineer needs a shortlist: which models on the Claude API apply rules about reusing their reasoning across a long conversation? She will test a plain chat version and an agent version, and she wonders whether she needs two lists.

One list is enough. The feature is preserved thinking, which decides which thinking blocks from earlier turns a model can use once they are sent back. On the Claude API, nine models have it:

- Claude Fable 5.2 and Claude Fable 5.1
- Claude Mythos 5.2 and Claude Mythos 5.1
- Claude Opus 5.6 and Claude Opus 5.5
- Claude Sonnet 5.6 and Claude Sonnet 5.5
- Claude Haiku 5.5

The Messages API and Managed Agents share this same set, and the feature is always on in both. Her cost estimates should count usable thinking blocks, since they are billed as input.